Nadia administers the identity provider for a design studio. Her habit is to require a secret from every app and to issue tokens that last a month so nobody complains about logging in. Now the studio's new MCP server can't be reached from the desktop clients that staff use.

Many MCP clients are public clients, meaning they have no secret. An authorization server used for MCP must accept them, and its metadata should list `none` among the token endpoint's authentication methods:

```json
"token_endpoint_auth_methods_supported": ["none"]
```

The month-long tokens need to change as well. Access tokens should be short-lived, because a stolen token works until it expires. For public clients, the authorization server must rotate refresh tokens. Nadia allows clients without secrets, shortens the access token lifetime, and confirms that refresh token rotation is on.